**Scheme checks are the driver's job**

The driver, meaning your code that operates the browser for Claude's beta browser toolset, is responsible for URL schemes. Neither the Python SDK nor the TypeScript SDK looks at a URL's scheme. Your driver therefore has to refuse each scheme it isn't meant to open, with `javascript:`, `view-source:`, `data:` and `file:` as examples. For most drivers, `http` and `https` are the only ones needed.